To have a Claude apps gateway policy's Claude Code settings take effect in Claude Desktop's Code tab, four things must be true together. Claude Desktop needs to be 2.9939.2 or newer, and the policy needs a `desktop` key, even just `desktop: {}`. The session's machine, which is the remote host when working over SSH, must have Claude Code managed settings naming this gateway and must connect to it by HTTPS on a private network. The settings that then apply, except some provider and model variables, are those under the policy's `code` key.